The remaining-tokens budget block is something the server emits in the advisor model's prompt when `max_tokens` is set on the Claude API advisor tool (beta). The advisor is the higher-intelligence model that the executor model consults for planning, and `max_tokens` bounds its thinking plus text per call. The block tells the advisor about its remaining token budget so that it shapes its own output toward the cap.